The review result email for a Linked billing app (Claude Platform OAuth, beta) usually goes to the person who triggered Anthropic's review. For a submission, that's the person who published the app. For an edit to a live app, it's the person who saved the change. The outcome of the publishing review also appears on the app's page in the Claude Console.